**One session shows `requeued` over and over**

*Someone on my team keeps clicking Retry on a stuck Claude Code session, and every time our hook logs `requeued`. What's going on?*

That value of `CLAUDE_RUNNER_SPAWN_REASON` means the session was put back in the queue. In Claude Code self-hosted environments (public beta, Team and Enterprise plans), that happens, for example, when an Owner selects **Retry** or when a blocked session receives a new message.

When the same session keeps getting it, read the error on its `nack session=` lines in the orchestrator log, which are written when the orchestrator reports a failed spawn request to Anthropic. Find them by searching for the session's `CLAUDE_RUNNER_SESSION_UUID`. If the `spawn-runner` hook exited 0, read the runner's log. Spawn reasons require Claude Code v2.1.318 or later on the orchestrator.